**Creating a federation rule from Go**

To add a federation rule to an organization with anthropic-sdk-go, Anthropic's SDK for Go, a program fills in an `anthropic.OrganizationFederationRuleNewParams` value and sends it as a POST to /v1/organizations/federation_rules. The method behind that request is `client.Organization.Federation.Rules.New`, and the result is a `*anthropic.FederationRule`. Fetching, changing, listing and archiving rules use its four siblings on `client.Organization.Federation.Rules`: `Get`, `Update`, `List` and `Archive`.

```go
// body is an anthropic.OrganizationFederationRuleNewParams
rule, err := client.Organization.Federation.Rules.New(ctx, body)
```